**After a networking change, risk detection vanished from the console of our self-hosted Managed Agents server. We now strip auth headers at the edge and allowlist paths. Is that related?**

It could well be. For risk detection to appear in the console, every proxy has to pass this path:

```
/cma-server/console/features
```

Each proxy must also pass the caller's `Authorization` header with that request. Your change may have broken either requirement, so add the path to the allowlist and stop removing the header for it. Review every proxy in the chain, including any that sit behind the edge one, because the rule applies to all of them.